A market researcher gives Claude one long request: read the survey comments, group them into themes, count each theme and draft a report. The results vary from run to run, and a step sometimes comes out wrong.

Prompt chaining fits this case. It means breaking a complex task into smaller subtasks and giving each one its own prompt. Reference answers in the Claude Cookbook guide on retrieval augmented generation (July 2, 2024) explain why it helps: each subtask gets Claude's full attention, which produces fewer errors than doing everything at once and improves accuracy and consistency.

For the survey, she could send one prompt that identifies the themes, a second that assigns each comment to a theme, a third that tallies them, and a last one that drafts the report. Each prompt then asks Claude for one manageable piece of the work.